For Microsoft Foundry (hosted on Azure), Messages API support for mid-conversation system messages covers six models: Claude Opus 5.5, Claude Opus 5, Claude Opus 4.8, Claude Sonnet 5.6, Claude Sonnet 5.5 and Claude Haiku 5.5. These messages are `role: "system"` entries that add an instruction partway through a conversation. Microsoft Foundry (hosted on Anthropic) lists 13 models for the same feature, so naming Foundry alone does not settle whether a given model is supported. The hosting option has to be known too.